Some answers in a travel-itinerary chatbot's saved transcripts stop mid-sentence. The bot runs on Claude Managed Agents, and its developer stores whatever text was pieced together from the incremental fragments on the event stream.

Those fragments are the `event_delta` events of live previews, the opt-in feature (`event_deltas[]` on a stream connection) for rendering text while the model is generating. Previews are best effort. Under load the server may shed deltas for an event, in which case the client receives a contiguous prefix of the text and then no further deltas for that event.

The buffered `agent.message`, emitted after the model request finishes, still arrives complete. An accumulated preview must never be treated as final. The fix is to use the fragments for display only, then match the buffered `agent.message` by `id`, discard the preview and save that message's content to the transcript.